**Q: New to Claude Code. Is logging in with an account the only way to authenticate?**

It's one of several. Claude Code's authentication methods include OAuth login, credential variables such as `ANTHROPIC_API_KEY` and `ANTHROPIC_AUTH_TOKEN`, and the `apiKeyHelper` setting.

These methods interact. If your organization runs an LLM gateway, a proxy between Claude Code and the model provider, an active gateway credential is used instead of your personal claude.ai login. In interactive sessions, `ANTHROPIC_API_KEY` needs a one-time approval, and a key you declined earlier is ignored until you turn on **Use custom API key** in `/config`. Managed settings that include `forceLoginMethod` or `forceLoginOrgUUID` cannot coexist with either variable or with `apiKeyHelper`. Run `/status` and read the `Auth token`, `API key` and `Login method` lines to see what's active.